**Writing a test fixture for my response parser. What JSON does the Claude API send when a built-in tool search fails during execution?**

The HTTP status is 200, and the failure appears as a content block like this one:

```json
{
  "type": "tool_search_tool_result",
  "tool_use_id": "srvtoolu_01ABC123",
  "content": {
    "type": "tool_search_tool_result_error",
    "error_code": "invalid_tool_input",
    "error_message": "Invalid regular expression pattern: missing ) at position 1"
  }
}
```

The outer `type` is the same one that the tool search tool uses for successful searches, and `tool_use_id` holds the `srvtoolu_...` ID of Claude's search call. Branch on the nested `content.type`: a failure says `tool_search_tool_result_error` and carries `error_code` and `error_message`, whereas a search that ran says `tool_search_tool_search_result` and carries `tool_references`. The example above comes from a malformed regular expression.